**Practice problems with solutions: from the Amazon Bedrock console to the Verification Portal**

These problems concern a company setting up zero data retention (ZDR) for its eligible end customers on Amazon Bedrock.

**1. Where does the request begin in the console, and what is the program called in the AWS CLI?**
It begins on the **Trusted access programs** page, on the **Zero Data Retention for Platforms** card. CLI commands use `--program-identifier anthropic-zdr-platform` with `--region us-east-1`.

**2. Put the console actions in order.**
Click **Request access**, click **Generate token**, copy the application token, and click **Continue to Anthropic**. Paste the token when the Anthropic Verification Portal asks for it. A missing program or button, or a large number of accounts, is a reason to use the AWS CLI.

**3. The company has no Anthropic organization because it uses Claude only on Bedrock. What comes first?**
The admin creates a free Verification Portal account and selects **Company or organization**, before anyone requests access. User profiles go in that organization later. A company that has organizations picks the one on the Claude API holding its user profiles, as it can't unlink the AWS account itself. With profiles on Claude Platform on AWS, it asks the Anthropic account team how to get ZDR.

**4. The admin is signed in, the account is linked to the chosen organization, and the company has accepted the Platform Zero Data Retention terms. What remains?**
The admin still signs in and still links the account, choosing **Customer use** if prompted. Accepting the terms again is unnecessary.

**5. How long does the admin have?**
The admin has 10 minutes from when AWS opens the portal, in that browser. After that, request access again. A link made through the CLI works for an hour.